**Our code lives on GitLab. Everyone I sent my Claude Code session link to has GitLab access to the repo, so why does the link fail for them?**

GitLab access doesn't satisfy the check. If a Claude Code share link requires repository access, it won't open when the session's code sits on a Git host such as GitLab or Bitbucket. The same happens when the code was uploaded into the session.

The fix is on your side: share from a session whose repository is on github.com and wasn't uploaded. Recipients then need a connected GitHub account that can read that repository, because the link still requires repository access.